**Are Claude Code and regular Claude chat metered separately? I figured my terminal work had its own allowance.**

They're counted together. On a paid Claude plan (Pro, Max, or Ultra), your combined usage across Claude conversations and Claude Code in the terminal counts toward your limits, so a heavy coding session and a long chat both add to that combined total. Usage credits, which let you continue at pay-as-you-go pricing once included limits are fully used, work the same way. They apply to both interfaces, covering Claude conversations as well as Claude Code terminal usage.